Mei is a product manager planning a renewal-warning tool. Half of her sales team wants to hear about every faint worry, and the other half wants only well-supported alarms. She also doubts that an agent will consult reference material unless told to.

Both questions appear as system prompt experiments in the Account Intelligence breakout of Anthropic's `anthropics/agent-sdk-workshop` repository, which builds a pre-renewal briefing agent on mock accounts. The first is the evidence threshold: compare "Flag any risk signal" with "only flag risks with multiple confirming data points". The second is playbook adherence: add "Always check the churn-signals KB before assessing health" and see whether being explicit helps. KB here means the mock sales playbook knowledge base. Mei can run `./workshop breakout account-intelligence`, try each wording in the agent's system prompt, and compare the resulting briefings.